**I've been running social for years and assume the best-time feature in the Metricool plugin for Claude just gives one universal posting hour for all my accounts. Is that how it works?**

No, the answer is per network. In the Metricool Social Media Management plugin, the `metricool-best-time` skill gives the best days and hours to post on each of your networks, drawing on Metricool. For every network it shows the top three slots, expressed in the brand's time zone. After listing them, it offers to schedule a post in the top slot. A brand connected to several networks therefore gets a separate set of three slots for each one.